To cover workloads whose Idira Secure Workload Access SPIFFE IDs differ only in a closing pod or container name, a Claude API federation rule can match on the shared beginning of the ID. Be aware that access then extends to any workload whose ID begins the same way. Stop the shared part at a slash so that `my-service-account` doesn't also pull in `my-service-account-2`. In Workload Identity Federation, you express this through the rule's `subject_prefix` with a wildcard after the slash:

```text
spiffe://prod.example.com/k8s-nodegroup/ns/my-namespace/sa/my-service-account/*
```